**Q: I want to give a PR number to an MCP prompt in Claude Code. Do I need to wrap it in JSON or use named flags?**

Neither is needed. Claude Code exposes an MCP server's prompts as commands, and you pass arguments by putting them after the command, separated by spaces. To hand `456` to the `pr_review` prompt on a server named `github`:

```text
/mcp__github__pr_review 456
```

Several arguments work the same way, each separated by a space. This one passes `login-bug` and `high` to the `create_issue` prompt on a server named `jira`:

```text
/mcp__jira__create_issue login-bug high
```